**Q: Any reference layout for a response envelope I can have Claude fill in? I'd like a starting point for field names and types.**

One example schema for structured outputs, the Claude Platform feature that makes answers follow a JSON schema, has four top-level fields. In Python with Pydantic:

```python
from pydantic import BaseModel


class Payload(BaseModel):
    message: str


class APIError(BaseModel):
    code: str
    detail: str


class Metadata(BaseModel):
    request_id: str


class APIResponse(BaseModel):
    status: str
    data: Payload
    errors: list[APIError] | None = None
    metadata: Metadata
```

`status` is a string. `data` nests a `Payload` object holding `message`. `errors` is an optional list of error objects. `metadata` nests a `Metadata` object holding `request_id`. Pass the top-level class as `output_format=APIResponse` to `client.messages.parse` in the Anthropic Python SDK, with a supported model such as `claude-opus-5-6`.